# Code Review: Image Blocks for the Claude API in Python

A pull request adds two image paths to an app that calls the Claude Messages API through the `anthropic` Python SDK. One handles files on disk and the other handles catalog photos that already have web addresses.

**Submitted code for local files**

```python
with open("image.png") as f:
    image_data = base64.standard_b64encode(f.read())

block = {
    "type": "image",
    "media_type": "image/png",
    "source": {"type": "base64", "data": image_data},
}
```

**Comment 1.** The file needs binary mode, so open it with `"rb"`. The `data` field takes a string, so finish the encoding with `.decode("utf-8")`.

**Comment 2.** `media_type` sits at the wrong level. In a base64 image block it belongs inside `source`, next to `data`. The corrected version is:

```python
with open("image.png", "rb") as f:
    image_data = base64.standard_b64encode(f.read()).decode("utf-8")

block = {
    "type": "image",
    "source": {"type": "base64", "media_type": "image/png", "data": image_data},
}
```

**Comment 3.** The catalog path downloads each photo, encodes it, and reuses the base64 block. That work can go. Claude image blocks accept either of two source types: base64 for inline data, which fits the local files, and `url` for pictures that are hosted online, which fits the catalog. For those photos, send the address directly:

```python
block = {
    "type": "image",
    "source": {"type": "url", "url": "https://example.com/image.png"},
}
```

With the URL source, the app does no reading and no base64 encoding for that image.